A regional sales director, Omar, is back from a week away and sees that the Acme renewal is still open. He wants to know when anyone last touched it, what is outstanding, and whose move it is. Normally he would message three reps and wait.

Claude Tag answers this with one Slack message in the account or deal channel:

```text
@Claude what's the state of the Acme renewal? Last activity, open items, and who owns the next step.
```

Claude pulls from the connected CRM and the channel discussion, then replies in the thread with the last activity, the open items, and the owner of the next step for the named account. Omar can swap in any other customer's name. The prompt depends on the channel having a Go-to-market connection such as Salesforce, HubSpot or Gong, which supplies the account records.